# Decision Guide: Webinar or Video SDK Session in the Zoom QSS API

Besides an operation for meetings, the Zoom QSS API offers a QoS Summary operation for webinars and another for Video SDK sessions. This guide helps choose between those two using `skills/rest-api/references/qss.md`, a file in the partner-built Zoom plugin for Claude in the GitHub repository anthropics/knowledge-work-plugins.

**Are the people participants in a webinar?** Use the operation `dashboardWebinarParticipantsQOSSummary`. It sits under the Dashboards tag (a tag is a label grouping operations) and lists the webinar participants' QoS Summary:

```
GET /metrics/webinars/{webinarId}/participants/qos_summary
```

**Are they users in a Video SDK session?** Use `sessionUsersQOSSummary`, which lists the session users' QoS Summary. No other operation appears under its tag, Video SDK Sessions:

```
GET /videosdk/sessions/{sessionId}/users/qos_summary
```

**Where do these paths come from?** The file is an endpoint inventory that mirrors Zoom's official API Hub OpenAPI document for the QSS product area. Its methods and paths were generated from the API Hub `paths` object.

**Which scopes does the chosen operation need?** The inventory's tables show the method, endpoint, summary and operation ID, and they do not show scopes. The file notes that scope names are defined for each operation separately and that they frequently use granular names. Its instruction is to check the Zoom API Hub operation page for the exact scopes before implementation. An integration that covers both webinars and Video SDK sessions would therefore check the page for each of the two operations.